`skills.anthropic` and `skills.custom`, the two skill variants in the Anthropic Terraform provider's `anthropic_beta_agent` data source for Managed Agents agents, have identical schemas. Each exposes two read-only attributes, `skill_id` (String) and `version` (String). The type of `version` here differs from that of a predefined agent, a saved agent that a workflow run's plan can use, whose `version` is a Number.